**I assumed Claude calls a tool on my channel to ask for permission. Is that how relay works?**

No. With permission relay in a Claude Code channel (research preview; an MCP server that pushes events into a session), Claude Code itself, not Claude, invokes your notification handler when a permission dialog opens. The method is `notifications/claude/channel/permission_request`, and it carries four fields. In TypeScript, with `z` from `zod` and `send()` as your outbound function:

```ts
const PermissionRequestSchema = z.object({
  method: z.literal('notifications/claude/channel/permission_request'),
  params: z.object({
    request_id: z.string(),
    tool_name: z.string(),
    description: z.string(),
    input_preview: z.string(),
  }),
})

mcp.setNotificationHandler(PermissionRequestSchema, async ({ params }) => {
  send(
    `Claude wants to run ${params.tool_name}: ${params.description}\n` +
    `${params.input_preview}\n\n` +
    `Reply "yes ${params.request_id}" or "no ${params.request_id}"`,
  )
})
```

Treat `description` and `input_preview` as untrusted. The server must declare the `claude/channel/permission` capability, which is appropriate only when it authenticates senders.